**Detecting a blocked plugin uninstall in a script**

*Q: I script plugin cleanup with `claude plugin uninstall`. How do I detect the case where settings might still enable the plugin, and what clears it?*

Claude Code's `claude plugin uninstall` exits with code 1 in that case. Add `--json`, and the result includes `failureCode: "settings_still_on"`, which your script can match. The plugin remains installed, and nothing it saved is deleted.

To clear the block, do what the message's final sentence says. Either repair or replace the settings file it names, or open that file and take the plugin's entry out of `enabledPlugins` yourself. For example, a message might name `/home/user/project/.claude/settings.local.json`. After fixing the file, run the uninstall again. The same message text appears in `/plugin` if you uninstall from there.